`1d`, `1h` and `1m` are all usable `time_bucket_width` values when a Usage and Cost Analytics API report (beta header `analytics-usage-cost-2026-08-24`) groups by project or project tag with no other dimension. Here `cost_type` and `token_type` don't count as other dimensions.

| `time_bucket_width` | Longest range | Project tags in `group_by[]` |
| --- | --- | --- |
| `1d` or not set | 31 days | Up to 5 |
| `1h` | 3 days | Up to 1 |
| `1m` | 6 hours | Up to 1 |

A request beyond these limits returns a `400` error.